**My IDE can't find an `AnthropicAWS` class in Java, though that's what our Python team uses for Claude Platform on AWS. What am I missing?**

That name belongs to Python. Java's entry point for Claude Platform on AWS is `AwsBackend`, which is in beta. Your build needs two artifacts, `com.anthropic:anthropic-java` and `com.anthropic:anthropic-java-aws`, whether you use Gradle or Maven. In Gradle, with version 3.27.0 as the example:

```kotlin
implementation("com.anthropic:anthropic-java:3.27.0")
implementation("com.anthropic:anthropic-java-aws:3.27.0")
```

Configuration happens through methods. Use `.apiKey()` for bearer-token authentication, `.awsAccessKey()` with `.awsSecretAccessKey()` for SigV4 request signing, `.awsProfile()` for SigV4 with a named profile, and `.region()` for the region, which has no `aws` prefix. Java reads the environment only when you call `AwsBackend.fromEnv()`.